**I figured a deployment references its agent by ID, so it always gets the newest config. True?**

False. A scheduled deployment in Claude Managed Agents (beta) runs one specific version of its agent and holds on to that version even after the agent changes. Each deployment run records which one it used, for example `"agent": { "type": "agent", "id": "agent_01ghi789", "version": 3 }`. To advance to the agent's latest version, update the deployment and pass the same agent ID again in `agent`. With the Python SDK:

```python
client.beta.deployments.update(
    deployment.id,
    agent="agent_01ghi789",
)
```

In the C# and Go SDKs the field is named `Agent`. Repeat this update whenever you want later agent edits to reach the schedule.